`global` is the GCP location that a TypeScript `AnthropicGoogleCloud` client falls back to when none is specified, so a program calling Claude Models on Google Cloud (Anthropic managed) through `@anthropic-ai/google-cloud-sdk` does not have to choose one. Setting the GCP location explicitly is done either with the `ANTHROPIC_GOOGLE_CLOUD_LOCATION` environment variable or with the constructor option `location`.

```bash
export ANTHROPIC_GOOGLE_CLOUD_LOCATION=global
```